At a regional wealth manager, the head of strategy has a list of competing firms that run from large generalists to narrow boutiques, and the board wants them on one picture. He settles on a 2x2 matrix, which positions companies along two axes, and goes looking for axes that suit his own industry.

Anthropic's anthropics/financial-services repository includes a Market Researcher agent plugin, and the Frameworks Reference in that plugin's competitive-analysis skill has a line for Financial Services. It lists two common pairs: product complexity × customer sophistication, and scale × specialization.

Scale × specialization matches his list directly, since it separates firms by size on one axis and by how specialized they are on the other. For a second view, he can draw product complexity × customer sophistication, placing each firm by how complex its products are and how sophisticated its customers are.